**Q: Porting from Claude Sonnet 4.6. I replaced the thinking budget with adaptive thinking, and now our "show reasoning" panel is blank. What did I miss?**

You lost a default. On Claude Sonnet 4.6, the thinking `display` setting defaults to `"summarized"`, as it does on Claude Sonnet 4.5, Sonnet 4 and Haiku 4.5. Claude Sonnet 5.6 instead returns `thinking` blocks with a signature and no text unless you ask for text. Request summaries explicitly, as in this Python SDK call:

```python
client.messages.create(
    model="claude-sonnet-5-6",
    max_tokens=16000,
    thinking={"type": "adaptive", "display": "summarized"},
    output_config={"effort": "medium"},
    messages=[{"role": "user", "content": "..."}],
)
```

With `"summarized"`, Claude Sonnet 5.6 returns summaries of its reasoning along with the progress updates it writes between tool calls, so your panel can show both kinds of text.